**Can a cached Claude prompt last an hour? PHP syntax, please.**

Yes. Prompt caching in the Claude API offers a 1-hour TTL (time to live, the lifetime of the cache entry). With the Anthropic PHP SDK, you request it by adding `'ttl' => '1h'` to the block's `cacheControl` array. The type remains `ephemeral`. Here it is on a system prompt block, passed as an argument to `$client->messages->create(...)`:

```php
system: [
    [
        'type' => 'text',
        'text' => $longSystemPrompt,
        'cacheControl' => ['type' => 'ephemeral', 'ttl' => '1h'],
    ],
],
```

The value is the string `'1h'`, and it sits beside `type` inside `cacheControl`.